# Anatomy of one command: `ant profile set`

One line is enough to learn how the `ant` CLI, the command-line tool for Claude Platform, edits a profile. A profile is the name under which `ant` stores a sign-in and its settings.

```bash
ant profile set workspace_id wrkspc_01... --profile other-ws
```

**`ant profile set`** is the subcommand that writes. Its two companions for inspecting profile state are `ant profile list` and `ant profile get --profile other-ws`.

**`workspace_id`** is the key. It has no leading dashes because it is a positional argument. Six keys can occupy this slot: `workspace_id`, `base_url`, `organization_id`, `scope`, `client_id` and `console_url`.

**`wrkspc_01...`** is the value, also positional, and it comes directly after the key. Here it stands for the ID of the workspace that the profile should target.

**`--profile other-ws`** is the only flag on the line. It names the profile that receives the edit.

The line says nothing about tokens, and it does nothing to them. A token from an interactive sign-in is scoped to the workspace that it was issued for. After the command runs, the profile config names the new workspace, while the token that `other-ws` already holds stays bound to the earlier one. Getting a token for the new workspace takes a second command under the same profile:

```bash
ant auth login --profile other-ws
```

That sign-in names a profile, so it also makes `other-ws` the active profile, which is the one used by any later command that names none.